# True or false: six claims about Claude Opus 5.6

**1. A 1M-token context window on Claude Opus 5.6 requires a beta header.**
False. The window is 1M tokens with no header. Claude Opus 4.5 and Claude Opus 4.1 had 200k.

**2. A 700-token prompt is long enough for prompt caching on Claude Opus 5.6.**
True. The minimum cacheable prompt is 512 tokens. Claude Sonnet 5 required 1,024, and Claude Opus 4.8, 4.7, 4.6, 4.5 and 4.1 also had higher minimums. No code change is needed to benefit.

**3. Claude Opus 5.6 is warned before context editing removes tool results.**
False. Context editing, in beta, clears tool results, and only Claude 5.5 and earlier models get a warning first. Verify that the agent saves what it needs in time, for example with the memory tool. Otherwise, name the tools that return those results in `exclude_tools`.

**4. Reasoning from any Claude Mythos model carries over to Claude Opus 5.6.**
False. Among Claude Mythos and Claude Fable models, only Claude Mythos 5.2 and Claude Fable 5.2 qualify. It does carry over from Claude Opus 5.5, Claude Sonnet 5.6, Claude Haiku 5.5 and earlier models in those classes.

**5. A stored Claude Opus 5.6 conversation keeps its thinking blocks in whichever account replays it.**
False. The blocks work only in the producing account or a linked one, and the API drops them elsewhere. On the Claude API, an account is an organization. Replay through the original, or ask your account team about linking your organizations.

**6. Claude Opus 5.6 can use the browser use tool.**
True. The tool handles tasks inside webpages and is new to anyone migrating from Claude Opus 4.7, 4.6, 4.5 or 4.1.